A platform engineer at a publishing house is writing a thin HTTP wrapper so that colleagues can fetch their agents' session lists. She has to decide which Anthropic-specific request headers the wrapper should let callers set.

For List Sessions (`GET /v1/sessions`) in the Claude API's Managed Agents beta, there are three such headers, each optional:

- `anthropic-version`, a string such as `2026-10-21`.
- `anthropic-beta`, an array of beta names, such as `managed-agents-2026-04-01`.
- `anthropic-workspace-id`, a string holding a workspace ID.

Her wrapper can therefore expose two string settings and one list setting. A request that sends all three, plus the API key, looks like this:

```bash
curl https://api.anthropic.com/v1/sessions \
    -H 'anthropic-version: 2026-10-21' \
    -H 'anthropic-beta: managed-agents-2026-04-01' \
    -H "anthropic-workspace-id: $WORKSPACE_ID" \
    -H "Authorization: Bearer $ANTHROPIC_API_KEY"
```